**The `model` parameter of `guided_sublease_summary`**

`guided_sublease_summary` is a Python function in the Claude Cookbook guide "Summarization with Claude" (August 2024) that summarizes sublease agreements and accepts the model as a parameter. The default is `claude-sonnet-5-5`, and `max_tokens` defaults to 8192. Exposing `model` this way makes it easier to choose different Claude models for summarization depending on the task. Its signature is:

```python
def guided_sublease_summary(text, model="claude-sonnet-5-5", max_tokens=8192):
```

Calling `guided_sublease_summary(text)` with no further arguments uses both defaults.